**Labels readers can trust in a list of references**

Under an answer about refunds, a user sees three references: "untitled", "REFUNDS_v2_final", and "Shipping Guide" attached to a passage that is really about returns. The first says nothing, the second breaks the style of the rest, and the third misleads. Those labels came from the application, because Claude API citations carry whatever name was sent with each retrieved passage. Descriptive names that match the content and share one format solve all three problems. The value is set in the `title` field of each `search_result` block:

```json
"title": "Refund Policy"
```